Two dashboards in an operations manager's tracking sheet are both titled "Team dashboard", and her weekly merge, which matches rows by title, keeps collapsing them into one. The rows come from List Code Artifacts in Anthropic's Compliance API (`GET /v1/compliance/apps/code/artifacts`), and every Artifact it returns carries an `id`, the Artifact identifier. It is a tagged ID, and in the example response it has the `cart_` prefix:

```json
{
  "id": "cart_01Tu9VwXyZaBcDeFgHiJkLmN",
  "artifact_type": "code",
  "name": "Team dashboard"
}
```

She should key her sheet on `id`, since `name` can be null or a default title. For incremental exports with `updated_at` filters, the endpoint's guidance is to overlap the time windows generously and dedupe by `id`. Results are also sorted by this identifier, not by creation time.